**`rbac_group_grants_owner_access` and `rbac_group_owner_access_unconfirmed`**

`rbac_group_grants_owner_access` and `rbac_group_owner_access_unconfirmed` are two error codes of the Claude API's Delete RBAC Group endpoint, which Claude Enterprise organizations call with `DELETE /v1/organizations/rbac_groups/{rbac_group_id}`. Both come with HTTP status 400. Each appears as the value of `error.details.error_code` in the response body. The endpoint can return the API's general HTTP errors too.